**Sharing a project or skill with someone who hasn't joined yet**

A project or skill can be shared with an email address before its owner is an organization member, and the share is then pending. Anthropic's Compliance API logs the address in `invitee_email`, the shared item's tagged ID in `resource_id`, and its kind in `resource_type`. The `role` value is not held yet: the invitee receives it on joining the organization. In the output of `GET /v1/compliance/activities`, this event has the type `pending_share_created`.